Claude Cowork can combine Claude in Chrome with other sources of context in a single delegation, meaning one task handed to Claude. Suppose a team's customer health dashboard sits behind a login and has no connector. With the user already signed in, Claude pulls the accounts showing yellow or red through Claude in Chrome, gathers supporting context from Drive and Slack, and builds a one-page summary in the user's folder. That makes three sources of context from one request.